# Review of a test plan for sensitivity label blocking

An admin drafted this plan to verify that Claude for Excel, PowerPoint, Word, and Outlook refuse content with blocked Microsoft Purview sensitivity labels, an Enterprise plan feature:

> Add a label to the blocked list in Claude Organization settings. Immediately label a workbook with it (the label applies encryption) and email myself a labeled message. Test with a colleague who connects through our gateway. Treat any block from a label outside our list as a bug.

**Wrong test file.** Pick a Word, Excel, or PowerPoint file whose blocked label does not apply encryption.

**Wrong sender.** The labeled email should come from another account.

**No waiting time.** Leave a few minutes after labeling the items, and 15 minutes after changing the list.

**Wrong tester.** In the add-ins, labels are blocked for members signed in with an account in the Claude organization that chose them. Connections through a gateway, an API key, Amazon Bedrock, Google Cloud Vertex AI, or Microsoft Foundry use `access_policies` instead. Also confirm how the add-ins are managed: an organization that manages them from the Enterprise Admin Console sets document access policies on the console's Office Agents page rather than in Claude Organization settings.

**A false bug.** If a second Claude organization has connected the same Microsoft Entra tenant, the add-ins block the labels chosen by either one. A block from outside your list can be expected behavior.

**Missing pass criteria.** State three results. Opening the file makes the task pane show that Claude is unavailable. Selecting the email does the same. Attaching the file in another document ends with the file not uploaded.